When an agent addresses a `send_message` call to an ID that was never registered, the Claude Cookbook's async multi-agent orchestration recipe (Python) skips that ID and tells the sender. The tool result takes the form `delivered to [...]; unknown: [...]`:

```python
rids = block.input["recipient_ids"]
delivered = hub.post(name, rids, block.input["content"])
unknown = [r for r in rids if r not in delivered]
out = f"delivered to {delivered}" + (f"; unknown: {unknown}" if unknown else "")
```

Registered recipients get `{"from": sender, "content": content}` in their inbox and have their event set. The list of delivered IDs comes from the message hub's method `Hub.post`.